Which jobs deserve many agents, and which deserve one? An engineer at a drone-mapping company faces that question while writing instructions for an internal assistant that handles code, research and the occasional contract.

The assistant runs on Claude Managed Agents (beta) with dynamic workflows enabled, so it can write a workflow and start a run across many agents. Its system prompt should name the kinds of tasks in its domain that call for a run. Typical ones are scanning a whole repository, checking many sources, and reviewing more than a few contracts. The prompt also names the small tasks the agent does itself, since each agent in a run uses tokens:

```text
Start a workflow run to scan a whole repository, check many sources, or review more than a few contracts. Review one or two contracts yourself, without a run.
```